`StreamableHTTPServerTransport`, imported from `@modelcontextprotocol/sdk/server/streamableHttp.js`, is the transport class that the mcp-builder skill's Node/TypeScript guide (anthropics/skills, for projects already on SDK v1) uses for remote MCP servers. The pattern sets up an Express app with `express.json()` and a `POST /mcp` route. Each request gets a new transport, built with `sessionIdGenerator: undefined` and `enableJsonResponse: true`, which keeps the server stateless and prevents request ID collisions.

```typescript
import { StreamableHTTPServerTransport } from "@modelcontextprotocol/sdk/server/streamableHttp.js";
import express from "express";

const app = express();
app.use(express.json());

app.post('/mcp', async (req, res) => {
  const transport = new StreamableHTTPServerTransport({
    sessionIdGenerator: undefined,
    enableJsonResponse: true
  });
  res.on('close', () => transport.close());
  await server.connect(transport);
  await transport.handleRequest(req, res, req.body);
});

app.listen(3000);
```